**Briefing: the Session Report plugin for Claude Code**

Session Report is a plugin listed in the Claude plugin marketplace on claude.com. It generates an explorable HTML report of Claude Code session usage, meaning a web-format document that a reader browses to see how their Claude Code sessions were used.

**Input.** The plugin works from local transcripts, the records of Claude Code sessions stored in `~/.claude/projects`. The `~` in that path stands for the user's home directory, so the material behind the report is on the user's own machine.

**Output.** According to its marketplace listing, the report covers five subjects:

1. Tokens, the units in which a model's input and output are counted.
2. Cache efficiency.
3. Subagents.
4. Skills.
5. The most expensive prompts.

Two of these, tokens and cache efficiency, describe consumption across sessions. Subagents and skills are named as areas of usage in their own right. The last item points at individual prompts and picks out the ones that were most expensive.

**Listing details.** The plugin's page is at claude.com/marketplace/plugins/session-report. That page links to the plugin's source code, and it showed an install count of 11,694.

Put as a single flow, Session Report takes the transcripts in `~/.claude/projects` as its starting point and turns them into one HTML report of Claude Code usage that can be explored by tokens, cache efficiency, subagents, skills and costliest prompts.